**An Admin API key showed up in a screenshot shared outside the company. Is deleting it enough?**

Deleting it is the first of three steps, and the same steps apply to a leaked Compliance Access Key.

1. Delete the key immediately. The deletion takes effect on the next request.
2. Audit the Compliance API Activity Feed for `compliance_api_accessed` activities by that key.
3. Rotate any downstream credentials that the leaked key could reach.

Read the audit with caution. Some Compliance API calls leave no activity in the feed, including calls that succeed, so finding nothing for the key does not show that it went unused. An Admin API key's calls to the Admin API also appear under other activity types, which takes a separate query without the `compliance_api_accessed` filter.